The maintainer of a Rails app has pinned an older release of the `anthropic` gem and asks what happens when the Claude API returns something that release has never seen. According to CLAUDE.md in `anthropics/anthropic-sdk-ruby`, the converters that turn responses into Ruby objects never raise on enum values, block types or fields that the SDK version doesn't model.

An unknown enum member comes through as the raw String. An unknown `type` inside a union of models is coerced best-effort into the nearest known variant class, whose `#type` is then that raw String, with the unknown fields still reachable through `#to_h`. Only wholly unmatched values stay Hashes.

One consequence matters for his code: a class match can receive unknown data. Where the distinction counts, he should check `type` or the generated constants instead of trusting the class alone.